Halfway through a long debugging conversation, a mobile developer decides she wants a different model and switches. Claude Code asks her to confirm, and she wonders why it bothers.

Changing either the model or the effort level mid-conversation can bust the prompt cache, the server's stored state for the conversation so far, and that can increase token cost. Lydia Hallie's article of August 14, 2026 therefore recommends setting both before starting.

Both settings also persist. `/model` and `/effort` remember the last choice as the default for the next session, so yesterday's selection carries over silently. Hallie's tip is to run each once in a fresh session to see what is actually selected:

```
/model
/effort
```

She writes that "you want that decision to be deliberate." The cheap moments to switch are the start of a session or right after `/clear`.